Midway through a task at claude.ai/code, Malik, a freelance web developer, notices a card in the conversation listing two plugins and an **Add** button. He never asked for anything like it, and he wonders whether the work has stalled until he clicks.

It has not. In a Claude Code cloud session, a card that lists one or more plugins with an **Add** button is a plugin suggestion: Claude is proposing plugins for the task at hand. Claude can make such suggestions unprompted, which explains why the card appeared on its own.

Malik is under no obligation to respond. Claude continues with the task whether he accepts the suggestion or ignores it. If he does select **Add**, the plugin is turned on for his claude.ai account and remains on after the session ends.